**My professor just announced that Pensive is the official AI Teaching Assistant for our class. What do I get out of it as a student?**

Anthropic's case study on Pensive lists three student benefits when an instructor brings it in as the course's official AI Teaching Assistant. You can work through past exams and assignments interactively with an AI tutor that is available 24/7. You get support with lecture notes, where answers come with citations to the course materials. And during classroom discussion sections, real-time assistance is available. Pensive uses Claude for the majority of its product features.